A code-review assistant streams its Claude API responses. One response often requests several file reads, and the developer sees the first request fully arrive while the loop sits idle until the whole response ends.

In a streamed response, each tool call ends with its own `content_block_stop` event. The agent loop can start an independent, read-only tool at that event, so the first file read runs while the rest of the response is still streaming.

This is a deliberate exception to the usual rule of checking the response's stop reason before running a tool, and that is why it is limited to read-only tools. File reads qualify; a tool that posts a review comment should wait for the stop reason. The loop validates the parsed input against the tool's schema before starting, and discards the result if the stop reason is anything but `tool_use`.